**Q: If our bootstrap endpoint is down on Monday morning, won't Claude Desktop just reuse Friday's settings?**

Don't count on that. The response from your bootstrap server, the HTTPS endpoint that supplies each user's configuration, is cached in memory, and only a cached response from the current session helps. When the fetch fails and there is none, Claude Desktop starts in a degraded state: no inference provider is configured, and the user is prompted to sign in.

The same degraded start happens when the user hasn't signed in yet. The exception in both cases is a device that can use its own inference connection.